**Failing at startup when the Zoom webhook secret is missing**

To stop a webhook server from running without its secret token, the partner-built Zoom plugin's Express.js example checks for the value as soon as configuration is loaded and throws an error when it is absent:

```javascript
require('dotenv').config();

const WEBHOOK_SECRET_TOKEN = process.env.ZOOM_WEBHOOK_SECRET;

if (!WEBHOOK_SECRET_TOKEN) {
  throw new Error('ZOOM_WEBHOOK_SECRET environment variable is required');
}
```

The variable being read, `ZOOM_WEBHOOK_SECRET`, is kept in a `.env` file alongside `PORT=3000` and `NODE_ENV=production`, and the `dotenv` call on the first line loads that file.